**Two places a pasted key set can live**

Keys entered by hand may sit in the authorization server's trust for grants and also in a registered client. Each time a self-hosted Claude Managed Agents deployment has a new set, the administrator immediately swaps the whole set in both places. Fetching follows a different rule: hold the result no longer than 5 minutes. Either way, the material that verifies workload authorization grants is what the operator supplied alongside the deployment's issuer URL, the key set at `jwks_uri`.